After finishing a newsletter, a personal trainer wants to look at something unrelated in his GoHighLevel account: his calendar. None of his installed skills seems made for that. The Email Marketing for GoHighLevel plugin in the Claude marketplace includes a skill for such cases, named more-gohighlevel-tools. It reads or changes parts of GoHighLevel other than email campaigns, and it shows everything MakeBox can do there. Its description says to use it when no other installed skill fits, which is the trainer's situation. The plugin's listing says that users get all MakeBox tools for GoHighLevel, more than 700 actions for contacts, conversations, calendars, deals, workflows, invoices, social posts, AI agents and more. Calendars are on that list, and the trainer can also ask what else MakeBox can do in GoHighLevel.